Besides its required arguments, the `anthropic_workspace_service_account` resource in the Anthropic Terraform provider (public beta) exposes three read-only attributes. `created_by_actor_id` is a String that identifies the actor who created the membership. `id` is a String, described in the schema as the tagged service account ID. `implicit` is a Boolean that marks the implicit default-workspace membership.